A program lead at an education nonprofit has just learned that her team is changing direction on its mobile app. The news cannot wait for Friday's regular report, and she is unsure what kind of message it should be. The stakeholder-update skill in Anthropic's Product Management plugin tells Claude to start by asking what kind of update is wanted, and it distinguishes four types. Weekly is a regular-cadence update on progress, blockers and next steps. Monthly is a higher-level summary with trends, milestones and strategic alignment. Launch is the announcement of a feature or product launch, with details and impact. Ad-hoc is a one-off update for a specific situation such as an escalation, a pivot or a major decision. Her change of direction is a pivot, so Ad-hoc fits, while her Friday report remains a Weekly.